`hooks/agent-stop-notification.sh` is the hook script in the multi-agent-swarm Claude Code plugin that notifies the coordinator when an agent becomes idle. Two guards can end it early with exit code 0 and no notification. The first fires when the settings file `.claude/multi-agent-swarm.local.md` is missing, meaning no swarm is active; the second fires when the file's `enabled` field is anything other than `true`.

```bash
SWARM_STATE_FILE=".claude/multi-agent-swarm.local.md"

if [[ ! -f "$SWARM_STATE_FILE" ]]; then
  exit 0
fi

if [[ "$ENABLED" != "true" ]]; then
  exit 0
fi
```